An animal shelter's volunteer developer wants a grant-writing helper that can look up funders online, read last year's applications from disk and write a short script to total the expenses. Writing a separate function for each ability looks like weeks of evenings.

Claude Managed Agents (beta, header `managed-agents-2026-04-01`) offers a pre-built toolset for writing code, reading files, searching the web and more. One entry in the `tools` list of the agent, the saved configuration that sessions run from, switches it on. With a configured Python SDK `client`:

```python
agent = client.beta.agents.create(
    name="Grant Helper",
    model="claude-opus-5-6",
    system="You help an animal shelter prepare grant applications.",
    tools=[
        {"type": "agent_toolset_20260401"},
    ],
)
```

This call sets no permission policy, so the toolset's default, `always_allow`, is in force. It applies unless the developer configures a policy. On Amazon Bedrock, some agent setup works differently.